Your own certificates make it possible for multiple clusters to share a single certificate authority (CA) for MCP tunnels in Claude Enterprise. You create that CA, and an Owner or Primary Owner adds it in claude.ai. The alternative, a setup token, has the tunnel stack's setup component create and add the CA, and it doesn't allow one CA to be shared among several clusters.